Sellers on a secondhand-bicycle marketplace upload photos, and the Claude API drafts a listing from them: frame style, color, handlebar type. The app forwards each picture at the largest size the camera produced, and sellers notice a lag before the draft begins to appear.

Images are input, and uncached input tokens add to time to first token, the wait before Claude's output starts, on every call that sends them. Sending images at the resolution the task needs is one way to trim that input. The developer can resize photos before the request, choosing the size by job: naming a frame color calls for less detail than reading a stamped serial number.

Resizing changes what the model sees, so an eval should confirm that listings remain accurate at the chosen resolution. The seconds saved depend on the model, workload, traffic load, time of day and network, and have to be measured.